**Working out expiry times after refreshing a Linked billing token**

*I'm new to OAuth. My refresh for a Claude Linked billing customer came back 200. What should I save, and how do I know when things expire?*

A successful refresh in Linked billing (Claude Platform OAuth, in beta) returns four values: `access_token`, `refresh_token`, `expires_in` and `refresh_token_expires_in`. Save both tokens, since the new refresh token replaces the one you sent. The two lifetimes are durations, so Anthropic's Python sample turns them into Unix-second timestamps, using a time it notes before the request goes out:

```python
issued_at = int(time.time())  # before sending
# ... send the refresh and get `response` ...
body = response.json()
expires_at = issued_at + body["expires_in"]
refresh_expires_at = issued_at + body["refresh_token_expires_in"]
```

`expires_at` belongs to the access token, and `refresh_expires_at` belongs to the refresh token.